Priya maintains a Python web scraper that sometimes returns fewer results than it should. She is building a review agent on Claude's API and wants it to keep what it discovers instead of forgetting it when the chat ends.

Claude's memory tool (`memory_20250818`) fits this need. It lets Claude write notes to files under a `/memories` directory, and it is implemented client-side, in her own application.

The Claude Cookbook tutorial "Memory & context management with Claude Sonnet 4.6" (published May 22, 2025) showed the basic cycle in its first code review session. Claude Sonnet 4.6 checked its memory, which was empty on the first run. It then identified a race condition: several threads modified `self.results` and `self.failed_urls` without synchronization. Finally, it stored the concurrency pattern in memory for future reference. Priya's agent would follow the same order: check, work, save.